A data-migration agent runs for hundreds of turns, resending the entire conversation each time, and the pause before each reply begins has become noticeable. At the end it writes a very long report, and when that response stops early the team regenerates it from the top.

Message threads in the Messages API address the pause. Each request sends only the new messages, which gives long-running agents a faster time to first token, the delay before output starts, especially in long conversations.

Resumable Messages, also a Messages API feature, addresses the report. It continues a long response from where it stopped, using a resumption token. The agent uses that token to carry on from the stopping point and avoids starting the report over.